**A colleague told me that most of the code at Anthropic is written with help from Claude Code. Is that right?**

Your colleague is right, going by Anthropic's own account. On January 29, 2026, the company reported that across its teams, 70–90% of code was being written with Claude Code assistance. The figure is a range across teams, and it refers to code written with assistance from the tool. Anthropic gave the number while introducing contribution metrics, a Claude Code feature released that day in public beta, which lets other organizations track pull requests merged and code committed with and without Claude Code assistance.